Duplicates and already-answered calls clutter the history that a client reads after a reconnect in Claude Managed Agents with async tools (beta). A subagent's call also appears on the primary thread, so each call should count once. A result on the thread that made the call removes it, and for built-in or MCP calls a confirmation there does too. The pool being filtered consists of custom tool calls plus calls where `evaluated_permission` is `ask`, spelled `evaluatedPermission` in Java and PHP and `EvaluatedPermission` in C# and Go.